Two tickets land in the tracker for a traffic-signal simulation app, both titled "Claude ran out of time," and a triager merges them as duplicates. One log shows `execution_time_exceeded`; the other shows `detection_timeout`.

They describe separate events in the Claude API's code execution tool, the sandbox where Claude runs code.

- `execution_time_exceeded` is an error code. The API returns it when a whole tool call exceeds the maximum execution time.
- `detection_timeout` is a status message inside a normal code execution result, alongside a non-zero `return_code`. It appears when one Python cell passes the 90-second wall-clock limit in programmatic tool calling, the feature that lets sandbox code call the request's other tools (`code_execution_20260120` or later, not on Claude Haiku 4.5).

The tickets should be split again, and the app's handler should look for the first as an error code and the second in the result's output.